Customers of a moving company ask its assistant for a truck quote and a storage quote together. The truck price comes back first, yet the chat shows nothing, and the logs reveal an empty `thinking` block followed by a call to `wait`.

With async tool calls on the Claude API, Claude can report one call's outcome and then use the `wait` tool for a call that is still running. The report is therefore text written before a tool call. On some models that text can be returned as a `thinking` block, and at those models' default `thinking.display` the block is empty. An interface that renders only `text` blocks might never receive the truck price report.

An application that has to display such reports gives Claude a tool that sends the user a message, declared in `tools` on the first request.